**Did the MCP folks consider skipping a default schema version, or supporting several equally? And why allow overrides at all?**

Yes, they considered both. SEP-1613, the Model Context Protocol (MCP) proposal created on 2025-10-06, rejected three alternatives to JSON Schema 2020-12 as the default. Draft-07 as the default was rejected after community feedback as an older, less capable version. Having no default was rejected as unnecessarily verbose because it adds boilerplate. Multiple equal versions were rejected for creating unpredictability and fragmentation.

The proposal still let a schema name a different version in an explicit `$schema` field. That supports migration paths for existing schemas, gives flexibility without protocol changes, and follows JSON Schema best practices. The current MCP specification, not this historical proposal, is authoritative today.